**Comparison: local setup versus per-change work in the Anthropic SDK for Rust**

A contributor to the Anthropic SDK for Rust (GitHub repository anthropics/anthropic-sdk-rust) meets two kinds of task. Some prepare a machine for development, and others accompany a change that is being submitted.

| Task | Kind | What it involves |
|---|---|---|
| Toolchain | Setup | Rust 1.94.1 or later, plus a C compiler |
| Linux additions | Setup | pkg-config and the OpenSSL headers |
| Test dependency | Setup | Node.js |
| Bootstrap and build | Setup | `./scripts/bootstrap`, then `cargo build` |
| Tests | With a change | `./scripts/test`, confirming that all tests pass |
| Changelog entry | With a change | A new file in `.changelog/` |

The setup tasks differ by platform in one respect. Linux calls for pkg-config and the OpenSSL headers in addition to Rust and the C compiler, and Debian and Ubuntu users get them by installing `pkg-config` and `libssl-dev`. The development setup itself runs the bootstrap script ahead of the build:

```sh
./scripts/bootstrap
cargo build
```

Among the tasks that accompany a change, the changelog entry is the one that produces a file of its own. A contributor records the change by adding a new file to the `.changelog/` directory. The contributing guide illustrates this with `.changelog/close-socket.md`, containing a line such as `fix(client): close the socket on timeout`.